**Is the Video SDK endpoint list in the Zoom Claude plugin something a person typed up by hand?**

No. The file `video-sdk-api.md`, which sits in the `rest-api` skill of the partner-built Zoom plugin in Anthropic's anthropics/knowledge-work-plugins repository, says its methods and paths are generated from the `paths` object of the official Zoom API Hub OpenAPI document. That document lives at `https://developers.zoom.us/api-hub/video-sdk/methods/endpoints.json`, and the file mirrors it for this product area. The file calls itself the "Authoritative endpoint inventory for Video SDK," so within the plugin it is the place to look up which endpoints exist and what they are called.